**Q: What actions can Claude take with computer use?**

Claude's computer use feature, which gives Claude control of a desktop environment, covers five kinds of activity:

- Taking screenshots to see what is on screen
- Clicking buttons and links
- Typing text into forms and applications
- Navigating between different applications and browser tabs
- Following multi-step processes that require visual feedback

The last item ties the others together. Because Claude can take a screenshot to see what the screen shows, it can work through a process whose steps depend on what appears in the interface. For security, these actions should always happen inside an isolated environment that is separate from your main system.